**Troubleshooting: `401 Authentication failed` from a Kubernetes pod using Workload Identity Federation**

**Context.** A pod in a self-managed Kubernetes cluster uses Workload Identity Federation (WIF) to trade its projected service account token, a cluster-signed JWT, for an Anthropic access token for the Claude API.

**Symptom.** The exchange comes back as HTTP `401` with the error type `authentication_error` and the message `Authentication failed`. The response is opaque and does not say what went wrong.

**What success looks like.** A working exchange yields an `access_token` prefixed with `sk-ant-oat01-`, together with `expires_in`, a number of seconds.

**Step 1: read the deny reason.** Open the authentication history page in the Claude Console at `platform.claude.com/keys/workload-identity?tab=history`. The reason for the rejection is shown there.

**Step 2: suspect the signing keys.** On the Kubernetes side, the cause seen most often is a JWKS key mismatch. The JWKS is the set of keys Anthropic uses to validate token signatures. If the federation issuer (the registered record of the cluster as a token signer) is in `inline` mode, its keys were pasted in, and they go stale when the cluster rotates its service account signing key. Fetch the current set:

```bash
kubectl get --raw /openid/v1/jwks
```

Update the federation issuer with the contents of the returned `keys` array, leaving out the surrounding `{"keys": [...]}` wrapper.

**If several clusters share an issuer URL.** Each cluster's JWKS belongs in a federation issuer of its own, with that cluster's federation rules bound only to it. Run the command against the cluster where the failing pod lives, and update that cluster's issuer.